`tls.crt` and `tls.key` are the two files that you provide when you issue the server certificate for an MCP tunnel in Claude Enterprise. Both must be PEM-encoded. This file rule is one of the server certificate requirements, and that whole set of requirements applies only in the case where you are the one issuing the server certificate.